**Inbox message endpoints in the Zoom Contact Center API**

`/contact_center/inboxes/messages` covers inbox messages for the whole account, `/contact_center/inboxes/{inboxId}/messages` covers those of one inbox, and adding `/{messageId}` to the second path targets a single message. The first two paths take GET to list and DELETE to delete. The single-message path is listed with DELETE. The Zoom plugin's inventory names the operations this way:

```
GET    /contact_center/inboxes/messages                         listInboxesMessages
DELETE /contact_center/inboxes/messages                         inboxesMessagesDelete
GET    /contact_center/inboxes/{inboxId}/messages               listInboxMessages
DELETE /contact_center/inboxes/{inboxId}/messages               inboxMessagesDelete
DELETE /contact_center/inboxes/{inboxId}/messages/{messageId}   inboxMessageDelete
```